**I've been telling Claude Code to use subagents for everything, figuring I'd get smarter and faster results for free. Am I wrong?**

Yes, on all three counts. Subagents, the helpers Claude delegates work to, cost mostly tokens: each one sends its own requests, and those count against the same usage as your main conversation.

They aren't always faster either. A fresh subagent must first gather context that your conversation already had, so it can turn out slower than doing the task in place.

As for smarter, by default a subagent is the same model, or a smaller one, working on the same task. What you gain is parallelism or a fresh pair of eyes, not a more intelligent answer.